**Q: Can I generate the Console Admin API key now and have it ready before the Safety Cases API reaches our organization?**

Wait until the API is available to you. A Console Admin API key (`sk-ant-admin01-...`) works for Safety Cases only if it was created while the Safety Cases API was available to the organization. A key made earlier gets a 403 when it requests Safety Cases, and the fix is to create another one.

Be careful about applying that diagnosis to every 403 on this API. When the request is for a flagged message rather than for Safety Cases, the 403 can have other causes and other messages, so read the error before you replace the key.